**Error codes of Delete Plugin**

Delete Plugin (`DELETE /v1/organizations/plugins/{plugin_id}`), in the Claude API's Plugins API for Claude Enterprise organizations, lists two specific error codes. `cmek_key_disabled` comes with HTTP status 400, and `sandbox_egress_restricted` comes with HTTP status 403. Each is delivered as the value of `error.details.error_code` in the response body. The endpoint can also return the general HTTP errors that any method of the API may return.